**Is there a Claude plugin for finding a charity I can trust?**

*Question: My team wants to pick a charity to support this year, and a couple of us would like to give time instead of money. Is there anything for Claude that helps with looking up legitimate organizations?*

Yes, the Benevity plugin covers this. It is listed on the Claude marketplace at claude.com/marketplace/plugins/benevity with the tagline "Find and engage with verified nonprofits." The plugin lets users search for trusted causes, and its listing names both kinds of support you mention: causes to donate to and causes to volunteer with. The search draws on Benevity's database of verified nonprofits. The marketplace page for Benevity includes an "Add to Claude" link, which opens in a new tab.